**Working in Java. How can I find out ahead of time whether removing a Claude Tag channel will turn Claude back on there?**

Look at what the channel would inherit. Call List Slack Workspaces in the Claude Tag API (beta, Claude Enterprise organizations only) with `includeInherited` set to `true`. That spelling applies to Java and PHP. The base name is `include_inherited`, and C# and Go use `IncludeInherited`.

Find the channel's workspace in the results and read its `enabled` setting (`Enabled` in C# and Go). A value of `true` means that removal would turn Claude back on, so keep the channel if Claude must stay off.

This check isn't sufficient for a channel shared across an Enterprise Grid. If Claude must stay off in such a channel, keep it and limit Claude in it.